**Q: How does Claude's upload call know my stream is a PDF? I don't see where the content type goes in the TypeScript SDK.**

It goes in the third argument of `toFile`, a helper that `@anthropic-ai/sdk` provides as a named export. `toFile` wraps a stream for a Files API upload, and you await it:

```typescript
import Anthropic, { toFile } from "@anthropic-ai/sdk";
import fs from "fs";

const client = new Anthropic();

const file = await toFile(fs.createReadStream("report.pdf"), undefined, {
  type: "application/pdf",
});
const uploaded = await client.files.upload({ file });
```

The stream comes first, this example passes `undefined` second, and the options object with the MIME type in `type` comes third. `client.files` needs SDK 0.119.0 or later and no beta header.